Retained copies under Enterprise Frontier Safeguards (EFS, beta) on Claude Models on Google Cloud (Anthropic managed) work as follows. After the organization gets access, workspaces configured to retain data, in Anthropic-managed storage or in your own bucket, may keep copies of API requests and responses. Your team can read one only if you connect **Safety Case and Transcript storage** or if Anthropic flags it for your review. Reconfiguring workspace or organization settings later leaves existing copies in place.